# Postmortem: two failures in the first rollout of an EC2 batch job

Our nightly Python batch job on EC2 was moved to Workload Identity Federation (WIF) for the Claude API. With WIF, the job asks AWS STS for a signed identity token and Anthropic exchanges it for an access token. The rollout failed twice.

**Failure one: STS did not know the operation.** The STS client reported that the `GetWebIdentityToken` operation did not exist. That symptom calls for two checks. The API is offered only on regional STS endpoints, so the client has to be pinned to a region, and the installed AWS SDK version has to include the API. We set the region and confirmed that our boto3 version had the method. The working call was:

```python
import boto3


def get_sts_web_identity_token() -> str:
    sts = boto3.client("sts", region_name="us-east-1")
    resp = sts.get_web_identity_token(
        Audience=["https://api.anthropic.com"],
        SigningAlgorithm="RS256",
        DurationSeconds=300,
    )
    return resp["WebIdentityToken"]
```

`Audience` takes a list, and the JWT comes back in the `WebIdentityToken` field.

**Failure two: Anthropic refused the token.** The exchange returned `401` with `authentication_error` and the message `Authentication failed`. That response is opaque, so we opened the authentication history page in the Claude Console, `https://platform.claude.com/keys/workload-identity?tab=history`, to read the deny reason. We had hit the most common AWS-side cause, an `iss` mismatch. The `issuer_url` we had registered belonged to our staging AWS account, and the STS issuer URL is unique to each account. The registered value must equal the account's STS issuer URL exactly, so we registered the production account's URL.

**How we confirmed the fix.** A direct exchange at `/v1/oauth/token` from the instance returned an `access_token` beginning with `sk-ant-oat01-` and an `expires_in` value, which is counted in seconds.